**Do I need the newest model for this?**

We're on `claude-sonnet-4-6` and would rather not migrate just to use memory stores with Claude Managed Agents in a self-hosted sandbox.

**Answer:** You can stay, because `claude-sonnet-4-6` is supported. Memory stores in self-hosted sandboxes, a beta feature of the Claude API, work with these 20 models:

- **Fable:** `claude-fable-5-2`, `claude-fable-5-1`, `claude-fable-5`
- **Mythos:** `claude-mythos-5-2`, `claude-mythos-5-1`, `claude-mythos-5`, `claude-mythos-preview`
- **Opus:** `claude-opus-5-6`, `claude-opus-5-5`, `claude-opus-5`, `claude-opus-4-8`, `claude-opus-4-7`, `claude-opus-4-6`, `claude-opus-4-5-20251101`
- **Sonnet:** `claude-sonnet-5-6`, `claude-sonnet-5-5`, `claude-sonnet-5`, `claude-sonnet-4-6`
- **Haiku:** `claude-haiku-5-5`, `claude-haiku-4-5-20251001`

Two of the IDs carry a date suffix, `claude-opus-4-5-20251101` and `claude-haiku-4-5-20251001`, so copy those in full.